**Group-level membership for Claude Tag's GitLab account**

Group-level membership means adding Claude's GitLab account as a member of a whole GitLab group instead of individual projects. For Claude Tag this is usually the simpler way to grant access, since the account need not be added one project at a time. It also carries forward: a project created later in that group is reachable by Claude without another grant.